At a furniture retailer, IT administrator Priyanka controls which MCP servers the developers' Claude Code installations use, through an exclusive `managed-mcp.json` file. A front-end developer reports that launching Claude Code with its Chrome option is blocked on his machine. Priyanka wants to permit that option without giving up her exclusive file.

Claude Code 2.1.282 added a managed setting for this case, `allowClaudeInChromeWithManagedMcp`. It lets the following command run alongside an exclusive `managed-mcp.json`:

```bash
claude --chrome
```

Because it is a managed setting, it belongs in the settings Priyanka manages as the administrator. The same release also changed the error shown when Chrome is blocked so that it names `allowClaudeInChromeWithManagedMcp`, which means the message the developer forwards to her already points to the setting involved.